The `default` segment in `https://platform.claude.com/workspaces/default/agents/sessions/` stands for the Default workspace. Appending a session ID to that address gives the trace page of a Claude Managed Agents (beta) session. When the API key belongs to any other workspace, `default` has to be swapped for that workspace's ID. With the Java SDK, the session ID comes from `session.id()` on the object that `client.beta().sessions().create` returns.

```java
System.out.println("Trace: https://platform.claude.com/workspaces/default/agents/sessions/" + session.id());
```